Civil mode of the `/claim-chart` skill in Anthropic's claude-for-legal repository loads elements by three paths. The first is the template library, `references/element-templates.md`, in the skill's directory. The second is custom: the user defines the elements, or pastes a jury instruction, statute or complaint count to be parsed into numbered elements. The third is affirmative defenses. Elements and pattern-instruction language vary by jurisdiction, so the template library is only a baseline, and the controlling pattern instruction or statute controls.